# Worked example: a Windows developer's day in Claude Desktop, September 11, 2026

A developer used Claude Desktop v1.52386.0 on a Windows PC in a third-party (3P) inference deployment. The PC had installed KB5124008 and did not have Git for Windows.

**Step 1: a Cowork task failed.** The app named the Windows update of September 8, 2026 as the cause and left the workspace in place, a behavior added in v1.52386.0 (2026-09-10) in place of deleting and reinstalling it. The workspace still could not reach files, and reinstalling Claude would not have helped. Chat with advanced file analysis was affected on this deployment too.

**Step 2: the developer opened the Code tab.** Claude Code was outside the issue, as were cloud sessions. A local session without a worktree started with no Git Bash, because v1.49585.0 (2026-09-08) had removed the Git requirement for such sessions.

**Step 3: a shell crashed.** Its terminal tab stayed open with a Restart option, an improvement from v1.49585.0. Closing another tab that showed a running command prompted a confirmation first.

**Step 4: a remote session needed Kerberos sign-in.** The administrator had set `sshTransport` (beta, added in v1.52386.0) to `system-openssh`, which runs the device's OpenSSH `ssh` program and uses the organization's SSH setup, including on Windows. The other values are `builtin`, for the app's own SSH library, and `auto` or unset, for the build's default.

**Outcome.** Microsoft resolved the Cowork issue on September 14, 2026. Installing the latest Windows update and restarting the PC restored file access.